Arjun has just joined a team whose codebase uses frameworks he has never seen. Claude Code makes the changes he asks for, but he ends every prompt with "and please explain why" so that he learns something along the way.

An output style makes that repeated request unnecessary. Output styles adjust how Claude Code communicates as it works, and Arjun sets one by running `/config`. The Explanatory style has Claude explain frameworks and patterns as it works, which is great for new codebases and matches his situation. The Learning style has Claude coach you through changes, so it suits the intern beside him who wants guidance on her edits. Their team lead, who has her own ideas about tone, can create a custom style to adjust Claude's voice.